How much changes in an existing SPIRE deployment before a workload can federate with the Claude API? Where the OIDC Discovery Provider is already in service, three needs remain. The workload must be able to retrieve its signed identity token (a JWT-SVID) for the audience `https://api.anthropic.com`. SPIRE must hold a registration entry for that workload. Finally, the issuer that SPIRE Server writes into tokens must be the discovery URL, and the setting that controls it is `jwt_issuer`.